**Q: I've been asked to set up Claude Code for our team, and I'd prefer not to write the settings from a blank file. Are there templates anywhere?**

Yes. The anthropics/claude-code repository on GitHub includes starter settings configurations for common deployment scenarios, at https://github.com/anthropics/claude-code/tree/main/examples/settings. They're meant as starting points, so adjust whichever one you pick to fit your needs. If you place the result in a project's `.claude/settings.json`, keep in mind that Claude Code applies its `permissions.allow` rules and `permissions.additionalDirectories` entries only after the folder is trusted. The file's `deny` and `ask` rules don't wait for trust, because they only restrict.